**Keeping Zoom App settings out of Git**

A Zoom App's server reads five values from the environment: `ZOOM_APP_CLIENT_ID`, `ZOOM_APP_CLIENT_SECRET`, `ZOOM_APP_REDIRECT_URI` (the ngrok address followed by `/auth`), `SESSION_SECRET` and `ZOOM_HOST`, which is `https://zoom.us`. The Debugging Guide in the Zoom plugin for Claude stores them in a `.env` file that is never committed. In `server.js`, `dotenv` makes them available:

```javascript
require('dotenv').config();
// process.env.ZOOM_APP_CLIENT_ID is now available
```

The `.gitignore` file gets two lines:

```
.env
.env.local
```